Classification consistency is a success criterion for support ticket routing with Claude. It assesses how consistently Claude classifies similar tickets over time, a property that is crucial for keeping routing reliable. The measurement method is periodic testing: run the model on a set of standardized inputs at intervals and see how consistently it classifies them. The target is a consistency rate of 95 percent or higher.